# Worked example: improving a vague prompt for Claude Code Action

Suppose a workflow for Claude Code Action, the GitHub action for Claude Code, has a `prompt` input that says only "Review this PR." The action's solutions guide (docs/solutions.md in anthropics/claude-code-action) offers advice that repairs it.

Context is missing first. The guide advises always beginning with `REPO: ${{ github.repository }}` and `PR NUMBER: ${{ github.event.pull_request.number }}`, with the specific instructions below them.

The rest follows from the guide's five best practices: be specific in prompts, include the expected output format, set clear success criteria, provide context about the repository, and use inline comments for code-specific feedback. A revised prompt, built from lines in the guide's examples, reads:

```yaml
prompt: |
  REPO: ${{ github.repository }}
  PR NUMBER: ${{ github.event.pull_request.number }}

  Please review this pull request with a focus on:
  - Potential bugs or issues
  - Security implications

  Rate severity as: CRITICAL, HIGH, MEDIUM, LOW, or NONE.
  Use `mcp__github_inline_comment__create_inline_comment` (with `confirmed: true`) to highlight specific code issues.
```

The focus list adds specificity, the severity scale shapes the output, and the last line sends code-level feedback to inline comments. Success criteria and a description of the repository remain for the workflow's author to add.

The `confirmed: true` argument makes each inline comment post immediately. Without it, a comment is held and classified after the session ends, and it is not posted if the run is cancelled, times out or crashes first. That handling exists so that test comments from subagents do not reach pull requests.